Every Friday, a research associate named Hana opens a dozen Benchling tabs and copies assay values, notebook remarks and sample details into a spreadsheet so she can describe how one antibody candidate is doing. The copying takes most of her afternoon.

She can put the question to Claude through the Benchling integration, a remote connector between Claude and the Benchling R&D platform. The integration brings Benchling's different data types together, namely experimental results and study data, notebook content, and structured records such as registry items and inventory, and provides one unified answer. That saves a scientist from manually piecing information together across entries or projects. Hana might ask, "Summarize this month's results and notebook notes for our lead candidate." Access requires a Benchling tenant with Benchling AI (Deep Research) and remote MCP enabled, plus V3 API access including the AI Agents endpoint.